**A route named `auth`: its URL and its reach**

A route named `auth` in a Claude Enterprise MCP tunnel maps an internal address to a tunnel hostname:

```yaml
routes:
  auth: https://sso.example.corp:8443
```

Claude reaches it at a URL such as `https://auth.abc123.tunnel.anthropic.com`, built from the route's name and the tunnel domain shown on the tunnel's page in claude.ai. That URL carries no port, and no connector is needed for the route. Every path on `sso.example.corp:8443` becomes exposed to Claude and to any process that can reach the proxy, so target an address that serves only the OAuth endpoints where possible.